Months ago, a developer added prompt caching to a home-renovation quoting tool, and nobody has verified since that it works in production. A measured profile from the Usage and Cost Analytics API replaces the assumption with data. In the rows of `GET /v1/organizations/analytics/usage`, comparing `cache_read_input_tokens` against uncached input (`uncached_input_tokens`) gives the real cache hit rate.

The same profile directly answers three more questions: how much traffic already uses the batch tier, how input balances against output, and where spend concentrates by model, API key and workspace. The matching `group_by[]` dimensions are `service_tier`, `model`, `api_key_id` and `workspace_id`. A Claude Enterprise organization can't split by key, workspace or service tier. Because reports cover the whole organization, the developer should confirm that the figures plausibly belong to the quoting tool.